A translation agency's developer is writing the runbook for a job that checks logged security sign-offs against live results. The Compliance API's daily Security posture check gives the outline. Each run starts after the day's daily re-read of the Activity Feed completes, so that late activities are already stored.

1. List the linked organizations with List organizations to get each `uuid`.
2. Call the Security posture endpoint once per organization.
3. Apply the set-aside rules to remove what cannot be compared.
4. Group the remaining stored attestation activities by security control and keep the newest by `created_at`, leaving one activity or none.
5. Find each control's single row in the decision table: Match, Expected, or Look into.
6. Act on the verdict. Most Look into results wait until the next run that reads the organization shows them again.